A run of the grow-pipeline skill, from Anthropic's small-business plugin, ends with a recap of one paragraph. It covers five things: what the market read said, how many prospects made the list and how the list was built, how many messages were drafted versus sent and to whom, what was written to the CRM, and what still needs the owner.